**Effort slider keybinding actions in Claude Code**

`effortSlider:decreaseEffort`, `increaseEffort` and `toggleUltracode` are keybinding actions that Claude Code added in version 2.1.284. They belong to the slider that the `/effort` command shows, which is operated with the arrow keys and the Tab key. Because these actions exist, those keys can be rebound in the `keybindings.json` file.